To stop the Claude task pane from opening automatically with a particular document, a Claude for M365 user needs the file to hold `false` for `Office.AutoShowTaskpaneWithDocument`, the method Microsoft documents for this purpose. The file has to be saved before the new value has any effect, and it keeps `false` until somebody re-enables automatic opening, at which point `true` is written. The control for this reflects the file's value once the chat has opened after sign-in or connection. It sits in the add-in's settings under **Auto-open Claude** and is labeled **In this file**.